**Design note: conversation history for a tool-using assistant on Claude Haiku 4.5**

*Question.* Should our history builder delete old thinking blocks, Claude's recorded reasoning, before calling the Claude API?

*Decision.* No. We send the history as it stands. Claude Haiku 4.5 keeps only the thinking of the turn in progress by default, and once a user message other than a tool result arrives, all prior thinking blocks leave the context without any work from us. The API proceeds as if we had not included them. Stripped thinking from earlier turns takes no context window space and isn't billed.

*What the model receives.* Take a five-message exchange. We send the user's question; an assistant message `[thinking 1] [tool_use]`; a user message `[tool_result, cache breakpoint]`; an assistant message `[thinking 2] [text]`; and a final user message `[text, cache breakpoint]`. As processed, the question and both later user messages are unchanged, while the assistant messages shrink to `[tool_use]` and `[text]`.

*What we can rely on.* Thinking blocks are the only thing taken out. Tool calls, tool results, text from either side and our prompt cache breakpoints all remain, so the record of which tool ran, what it returned and what Claude answered carries into the next turn.

*What we can't rely on.* The reasoning behind earlier answers is gone from the context for later turns. Message cache hits across turns are also limited: in the exchange above the miss starts where `[thinking 1]` stood, in the second message, and runs onward from there.